Kenji maintains a study assistant for an online school. Students want to submit photos of diagrams and see where an answer came from, and he sends the same long course text with every request. He wonders what Claude itself offers for these cases before he builds workarounds.

The "Features of Claude" module in the Claude Academy course "Claude with Google Cloud's Vertex AI" gathers the relevant lessons. It opens with extended thinking. Image support is the lesson for the photos, and Citations is the one for showing sources. Prompt caching, the subject to read up on for his repeated text, gets three lessons: Prompt caching, Rules of prompt caching, and Prompt caching in action. A quiz on features of Claude follows them.